`list()` calls in the beta Anthropic Rust SDK for the Claude API can be finished in two ways. Ending the call with `.await` returns a single page of results and nothing beyond it. Ending it with `.auto_pager()` in place of `.await` hands page fetching to the SDK, and the program then loops on `try_next().await?` while the SDK retrieves all the pages.